When ``a `tool_result` that holds a `tool_reference` block`` comes back for the first result of a tool call, the Claude Messages API is rejecting a running result (`status: "running"`) that carries `tool_reference` blocks. Let the tool finish, then send one final result where the rejected one was. Its `content` must consist of the `tool_reference` blocks alone. Adding anything next to them, such as a line of text, replaces this 400 error with another one: `cannot be mixed with other content`.